**Q: I assumed `platform_spend_limit_updated` always meant that someone changed the dollar amount, but I'm seeing these events while our limit stays the same. Is that a bug?**

It isn't. The Claude Compliance API feed (`GET /v1/compliance/activities`) logs `platform_spend_limit_updated` in three cases: the amount of an org-level spend limit changed, the limit was snoozed, or its snooze was removed. The last two explain updates with no new amount.

To tell the cases apart, check the boolean `ignore` field. It says whether the limit is being snoozed (ignored), and it is unset when the amount changed. A snooze looks like this, trimmed to the relevant fields:

```json
{
  "type": "platform_spend_limit_updated",
  "ignore": true
}
```

Because `ignore` is optional and nullable, don't read a missing value as `false`.